One afternoon, every Excel and PowerPoint upload at an auto parts supplier comes back to the screening server with no tag information, though the same files showed their tags that morning.

The file frames are reporting `sensitivity_labels.type` as `not_checked`. In Inference hooks file checks (beta, Claude Enterprise only), this means Anthropic didn't read the Microsoft Purview labels or the read didn't finish. Label reads are part of the beta, and while Anthropic pauses them, files that can hold a label give this answer. The supplier's AI security server needs a deliberate rule. Denying `not_checked` blocks harmless files at times, since a read can be skipped, slow or failing. Allowing it lets a labeled file through whenever a read is skipped or fails, as during a pause, and a file can also be built to make the read fail.